**XML tags combined with other prompt engineering techniques**

XML tags in a Claude prompt can be paired with other techniques instead of being used alone. The Claude documentation indexed by the Claude Cookbook guide "Retrieval augmented generation" (July 2, 2024) gave two pairings. Multishot prompting, which supplies examples, uses `<examples>` tags. Chain of thought, in which Claude reasons step by step, uses `<thinking>` and `<answer>` tags. The stated result is "super-structured, high-performance prompts".

```xml
<examples>...</examples>
<thinking>...</thinking>
<answer>...</answer>
```